**Q:** How long is the final quiz for AI Fluency for pK–12 Educators? I have one free period left today.

**A:** It should fit easily. The Course Quiz that closes AI Fluency for pK–12 Educators on Claude Academy contains 8 questions, and its listed time is 6 minutes. Across those 8 questions you will revisit the definition of AI Fluency, where generative AI falls short, how each of the 4Ds appears in everyday school situations, and student data protection. The passing score is 80%, so it helps to read each question carefully even though the quiz is short.